To extend Claude with custom tools and functions on Amazon Bedrock, a developer can study function calling, batch tool calling, tool interactions that span multiple turns, and built-in utilities at Claude Academy. JSON Schema is what the course uses for designing those custom tools. The course is "Claude with Amazon Bedrock", and the 13 lessons on these subjects make up its "Tool use" module.